**Q: `state` on `anthropic_compliance_settings`: boolean or string?**

Neither. In the Anthropic Terraform provider, the `state` argument of the `anthropic_compliance_settings` resource is a set of nested attributes. It has two optional ones, `enabled` and `disabled`. Neither of them has any fields of its own, so each is written as an empty object.

To turn the Compliance API on:

```terraform
state = { enabled = {} }
```

To turn it off:

```terraform
state = { disabled = {} }
```

The name of the nested attribute carries the meaning, and the inner braces stay empty. Before choosing `disabled`, note that turning the Compliance API off stops activity recording, and missed events can't be recovered.